Before a newsroom publishes a long article, its fact-checking agent looks up every claim online and reads the pages it finds. The editors want only the verdicts, yet each API response arrives packed with search hits and page text that Claude has already used. A developer wrote a filter to strip that material after it arrives.

Newer versions of the Claude API's web tools can leave it out of the response. On June 11, 2026, the web search tool gained `web_search_20260318` and the web fetch tool gained `web_fetch_20260318`. Both added a `response_inclusion` parameter, meant for agentic workflows, that drops consumed result blocks from the API response. Consumed blocks are the tool results that have already been used.

The fact-checker switches its two tool definitions to these versions and sets `response_inclusion` on them. Neither version requires a beta header.